Seconds after tagging Claude in the finance channel, Aisha notices she asked about the wrong quarter. She wants to halt the job before Claude gets further. Yesterday, in a private chat with Claude, she looked for a way to do the same thing and found none.

Claude Tag, which is Claude working in a Slack workspace, behaves differently in those two places. In a channel thread, a working indicator appears at the bottom of the thread when Claude picks up a task, and selecting **Stop** on that indicator interrupts Claude. A DM shows an "is thinking…" line instead, with no **Stop** button, which explains what Aisha saw yesterday.

Today she selects **Stop** in the channel thread and replies with the correct quarter. Claude reads every reply in a thread it is already in, so she needs no new mention.